The `propose_*` tools in Toffu, a marketing plugin on the Claude marketplace, are the tools whose names begin with `propose_`. Examples include `propose_change`, `propose_create_campaign`, `propose_update_ad_set` and `propose_write`. Each one stores the requested change and returns a preview of it. Nothing reaches the ad account at this step; a stored proposal runs only through a later call to `apply_change` or `apply_write`.